An engineer at a game-dialogue startup, Amara, is planning capacity for fifty studios that will each pay Anthropic for their own Claude usage. She assumes that every studio brings its own rate limits along.

Under linked billing, the beta feature that lets customers link their Claude Console organization to a platform, that assumption fails. Requests run in the platform's organization, and only the billing goes to the customer. All fifty studios share the startup's rate limits, model access, and service tier, so Amara has to plan against her own organization's limits. For the same reason, settings in a studio's organization, such as IP allowlists, encryption keys, and data retention, don't apply to these requests. The content is handled under the startup's agreement with Anthropic, not under the studio's agreement.